Where the data ends up separates two ways of observing Cowork and Claude Code. In one, your organization runs a collector, and per-event telemetry carrying token, cost, and host metadata flows into it while users work; that is Cowork's OpenTelemetry logging or Claude Code monitoring. In the other, Anthropic holds per-session transcripts and hands them over in response to a request from a Claude Enterprise organization; that is the Compliance API.